**Q: UI has a sort toggle, and clicking it breaks the transcript view**

Our viewer loads messages for a local session (one that ran on a user's machine) from the Claude Compliance API. After someone toggles the sort, the next request sends a new `order` with the saved `page` and returns a 400. Why?

**A:** Each `page` cursor from `GET /v1/compliance/apps/sessions/local/{session_id}/messages` is bound to two things: the session and the `order` it was issued for. Send it with either one changed and you get `invalid_request_error` with `The page parameter is not a valid cursor for this request.` Have the toggle discard the saved cursor and request the first page without `page`. Do the same when the user opens another session, and otherwise hold `order` fixed while paging.